**Saving your synthesis standards for future runs**

To have interview synthesis in Claude Cowork follow your taxonomy and quote format on later runs, spend a few minutes of conversation giving Claude those rules during the task. Then capture the work as a skill of your own, a saved version of the task that carries your standards:

```
Make what we've done in this task so far into a skill called /interview-findings.
```

Check what Claude produced and save it yourself if it isn't saved yet. The result is your `/interview-findings` skill.